Hannah, a release manager, tried to stop Claude from changing a finished project. She sent the repository's name in the read-only list alone and got a 400 with the code `repository_writable`.

The error comes from Update Bundle Repositories in the beta Claude Tag API (`POST /v1/organizations/claude_tag/bundles/{bundle_id}/repositories`), where a Bundle grants Claude write or read-only access to GitHub repositories. `repository_writable` means that an added entry of `read_only_repositories` names a repository the Bundle grants write access to, and the request left `repositories` out.

A mirror error exists for the other direction. The endpoint returns 400 `repository_read_only` when an added entry of `repositories` would raise read-only access that the Bundle grants and the request leaves `read_only_repositories` out.

Both cases are attempts to move a repository between lists, which requires sending both lists. Hannah resends with the repository in `read_only_repositories` and a `repositories` list without it.